Sales managers at a furniture distributor want to open their weekly team calls from the company's Android app as the person running the call. Kwame, the backend engineer, already supports people who merely attend, and he needs to know what changes.

The start (host) flow in the Android Join/Start Pattern answers this. The pattern is an example in the Meeting SDK skill of the partner-built Zoom plugin, in Anthropic's knowledge-work-plugins repository. For an attendee, the backend creates a short-lived SDK signature/JWT. For a host, the backend resolves two things: the host token, called `ZAK`, and a role-aware signature.

The app then executes the start flow and validates host privilege errors explicitly. Kwame therefore adds `ZAK` resolution and the role-aware signature to his server, and his Android colleague writes a specific check for host privilege errors in the code that starts the Zoom meeting.